**Practice exercises with solutions: Managed Agents sessions from the shell**

These exercises use the `beta:` commands for Claude Managed Agents in Anthropic's `ant` CLI. Assume `$AGENT_ID` and `$ENV_ID` already hold an agent ID and an environment ID.

**Exercise 1.** Start a session titled "Task" and store nothing but its ID in `SID`, without piping to `jq`.

*Solution.* The `--transform` flag selects a field by GJSON path, and `id -r` yields the bare value:

```sh
SID=$(ant beta:sessions create --agent "$AGENT_ID" --environment-id "$ENV_ID" --title "Task" --transform id -r)
```

**Exercise 2.** Print the text carried by that session's events.

*Solution.* List the events and transform each with the path `content.0.text`:

```sh
ant beta:sessions:events list --session-id "$SID" --transform 'content.0.text' -r --format json
```

**Exercise 3.** While attached with `ant beta:sessions connect "$SID"`, the input line turns into **Allow tool call?**. What caused this, and how do you refuse with an explanation?

*Solution.* A tool call is paused for approval, either under `always_ask` or under `auto` with no determination. Of the three options, **Yes**, **No** and **No, and tell the agent why**, pick the last and type the reason. The CLI emits `user.tool_confirmation` and places your words in `deny_message`.

**Exercise 4.** Serve the Console's session viewer for this session without launching a browser. Which component calls the API?

*Solution.* Run `ant beta:sessions connect "$SID" --web --no-browser`. A local server starts on `127.0.0.1`, the URL is printed, and the server stays up until Ctrl+C. The `ant` process makes the API calls. The page communicates with that process alone, so credentials remain inside the CLI.